**Saving a SHA-256 value before anything changes on the tunnel**

Before a new certificate authority (CA) is created for a Claude Enterprise MCP tunnel that runs on a server certificate you supplied, the outgoing CA needs a recorded identity. Find the CA that signed the `tls.crt` now deployed, change into the directory with its `ca.crt`, and keep the output of this OpenSSL command in your records:

```bash
openssl x509 -in ca.crt -noout -fingerprint -sha256 | cut -d= -f2 | tr -d : | tr A-F a-f
```

The result is the old CA's fingerprint.